Steering Claude in the middle of a task, by sending it messages that guide it in real time while it works, became possible in Claude Code 0.2.108. An earlier release had already allowed input during work in a different form: pressing Enter lined up additional messages in a queue. That queuing feature dates from version 0.2.75.